A maintainer inherited a deployment built from Anthropic's earlier Linear agent sample. He wants to compare his team's edits with the original code, but the example has since moved out of the folder it came from.

The Linear × Claude Managed Agents example, a bridge between Linear and Anthropic's hosted runtime for stateful, tool-using agents, moved to anthropics/claude-quickstarts. The last version of the code that lived in anthropics/claude-cookbooks is at commit `a97b9a2`, under `managed_agents/linear`:

```
https://github.com/anthropics/claude-cookbooks/tree/a97b9a2dc300635f0c26b5e05d0b54bbe0279ee5/managed_agents/linear
```

That link shows the folder as it stood at that commit, which gives him the old code to compare against. The current app is at `managed-agents/linear` in claude-quickstarts, where the setup method, webhook route, configuration file and workspace install rules differ from the old version.